**Why the log messages stopped**

Jonas is debugging a weather-data server over the Model Context Protocol (MCP). His client used to switch on diagnostic messages with one call at startup. Against a server that follows SEP-2575 ("Make MCP Stateless", created 2025-06-18), he receives results but not a single log line.

The silence is correct behavior. SEP-2575 replaces the `logging/setLevel` RPC with an optional field in each request's `_meta`:

```ts
"io.modelcontextprotocol/logLevel"?: LoggingLevel;
```

The field states the desired log level for that one request. A client opts in to log messages by explicitly setting a level. If the field is absent, the server MUST NOT send any log notifications for that request. Jonas removes the startup call and sets the level on each request he wants to observe, leaving it off the rest.

This proposal is Final and kept as a historical record; the current MCP specification defines today's requirements.